Why did a podcast show-notes agent on the Claude API start covering only the first half of each episode? Its developer had given it a task budget, a token allowance shared across the loop that the model watches count down, and had set the figure low. A budget that is too tight can make the model stop early or scale the task down. The developer's first idea was to top up the allowance partway through long episodes, but that has a cost: changing a task budget mid-task invalidates the prompt cache. The better route is to choose the budget before the task begins, set it above what healthy tasks need, leave it unchanged during the task, and check the eval, since pressure to finish can cost quality.